The platform engineer at a large retailer has requests from dozens of departments, each wanting its own procedures available to a shared agent. He fears the combined text will swamp the model's context window. Agent Skills address this with progressive disclosure, which Anthropic uses to protect the context window and make skills composable.

At runtime, the model is shown only each skill's metadata: the name and description from the YAML frontmatter of its SKILL.md file. If Claude determines a skill is needed, it reads the full SKILL.md. Supporting documentation in a skill's `references/` directory is loaded only on demand. In its January 22, 2026 article, Anthropic said this three-tier approach lets an agent be equipped with hundreds of skills without overwhelming its context window.